**Troubleshooting: cache misses in a Claude tool loop with thinking**

*Symptom:* An agent on the Claude API uses thinking and prompt caching, and its message history misses the cache more often than expected.

*Background:* Thinking blocks, which hold Claude's reasoning, can't have `cache_control`. They enter the cache as part of the content before a later breakpoint. In a tool loop, the history and its thinking blocks are cached when the request with the tool results goes out.

**Cause 1: the model strips earlier thinking.** Claude Haiku 4.5 keeps only the turn in progress by default. So do Claude Sonnet 4.5, Claude Opus 4.1, Claude Opus 4 and Claude Sonnet 4 on platforms that still serve them. A user message that isn't a tool result removes earlier blocks, and the cache misses from the first of them. Thinking block clearing can change this default.

**Cause 2: a block was dropped or cleared.** Check whether the application switched models or edited the history, since the preserved thinking rules can drop a block after either. Messages miss from that block on, while the removal leaves tools and system prompt cached. Interleaved thinking places blocks between tool calls, so a strip or a drop can invalidate more of the cache.

**Cause 3: the cache expired.** A task with long thinking can run past the 5-minute cache. The 1-hour cache duration preserves hits across such tasks.

*Not a fault:* Input counts that include thinking you don't see again are expected. Cached thinking blocks count as input tokens each time they're read.